Step 2.5 of the Clinical Trial Initialization Skill in Anthropic's anthropics/healthcare repository offers the user an optional custom protocol template. The prompt that Claude is told to show includes these lines:

```
If you have a template file (.md format), you can:
- Drag and drop it into this chat now, OR
- Type 'skip' to use the default templates in the assets/ folder
```

When the user types 'skip' or supplies no file, the workflow continues without a custom template and uses the templates in the `assets/` directory.